**Which memory stores a dream can read**

An archived memory store is not valid input for a dream, and neither is a store that lives in a different workspace from the dream. Dreams are the Claude API's beta jobs that read a store plus past sessions and write a reorganized result. Before calling `POST /v1/dreams`, pick an unarchived store from the dream's own workspace. Its `memstore_...` ID goes in the `memory_store_id` field of the `memory_store` entry in `inputs`:

```json
"inputs": [
  {"type": "memory_store", "memory_store_id": "memstore_..."},
  {"type": "sessions", "session_ids": ["sesn_..."]}
]
```